**An MCP server refused because of its name**

A refusal from `initialize`, `mcp_set_servers` or `claim_session` in the TypeScript Claude Agent SDK can come from the name given to an MCP (Model Context Protocol) server. Release 0.3.299 made all three turn down servers with a reserved name. Five names fell under the rule, and a host should avoid all of them: `__lookupGetter__`, `__lookupSetter__`, `__defineGetter__`, `__defineSetter__` and `__proto__`.